**Claude Code installs its extension whenever I start `claude` in a VS Code terminal, right? I'd like to prevent that.**

That startup behavior belongs to versions before Claude Code v2.1.318, which install or update the IDE extension when `claude` is started in a VS Code, Cursor or Devin Desktop terminal. The `/ide` command can install the extension too. One environment variable blocks both routes: set `CLAUDE_CODE_IDE_SKIP_AUTO_INSTALL` to `1`.

```bash
export CLAUDE_CODE_IDE_SKIP_AUTO_INSTALL=1
claude
```

With it set, `/ide` won't install the extension, and older versions won't install or update it at launch. If you prefer a setting over an environment variable, `autoInstallIdeExtension` set to `false` is equivalent.